Profiling her Windows recorder, Mei notices that it allocates fresh memory for every video frame it receives from the Zoom Video SDK. She wants to reuse memory while still coping with resolution changes.

The Zoom plugin's Windows Video SDK guide, in Anthropic's knowledge-work-plugins repository, offers a pattern for the Raw Data Pipe, which passes frames to a delegate. The delegate stores the RGB buffer along with its width and height, and it reallocates only when the stream's size differs from the stored size:

```cpp
class OptimizedRenderer : public IZoomVideoSDKRawDataPipeDelegate {
    unsigned char* rgbBuffer = nullptr;
    int bufferWidth = 0;
    int bufferHeight = 0;

    void onRawDataFrameReceived(YUVRawDataI420* data) override {
        int w = data->GetStreamWidth();
        int h = data->GetStreamHeight();

        // Reallocate only if resolution changed
        if (w != bufferWidth || h != bufferHeight) {
            delete[] rgbBuffer;
            rgbBuffer = new unsigned char[w * h * 3];
            bufferWidth = w;
            bufferHeight = h;
        }

        // Convert and render
        ConvertYUV420ToRGB(..., rgbBuffer);
        RenderToWindow(rgbBuffer, w, h);
    }
};
```